Why would recorded Claude API traffic contain no reasoning to send back? Look at the application first, since a harness that removes thinking before each request leaves nothing to check. Next consider turn length: a model with adaptive thinking can reply to a short turn without producing a thinking block, and Claude Fable 5.1 often does so at its default effort. Position matters as well, because a conversation's opening request has nothing earlier to replay. These three causes leave a capture unable to exercise the preserved-thinking check.